A junior associate at a firm is handed a copyright complaint that a publisher sent about a client's blog post. The partner wants to know by afternoon whether the publisher's claim holds up.

She can run the respond mode of the takedown skill in Anthropic's ip-legal plugin, from the claude-for-legal repository:

```
/ip-legal:takedown --respond
```

This mode reads the incoming DMCA notice, assesses license, fair use, defects, host §512(g) compliance and sender credibility, presents four options (comply, counter, engage or ignore), recommends one and writes a triage memo.

It does not validate the sender's claim. What the skill provides is a structured read, with every authority flagged for verification by a subject-matter expert. The associate can give the partner an organized triage, but someone with the expertise still has to check each authority before the firm treats the publisher's claim as sound or unsound.